The IB Terminology Reference in the ib-check-deck skill of Anthropic's pitch-agent plugin (anthropics/financial-services) offers no substitute word for hedges and fillers in investment banking (IB) materials. It gives an instruction for each one instead. "Kind of" and "sort of" are removed or made specific. "Really" and "very" are removed or quantified. "Pretty much" is removed or made precise, and "basically" is removed or clarified.